**What `programs.edc` reports, and why platforms skip it**

`programs.edc` reports Enterprise Data Controls on a Claude Platform user profile. Its name is close to `programs.efs`, but it doesn't apply to a platform that offers Enterprise Frontier Safeguards (EFS) to its customers, because a platform can't offer Enterprise Data Controls to customers. A customer's EFS status and the features the approval covers are in `programs.efs` (`Programs.Efs` in C# and Go), which is populated when the profile is retrieved with `GET /v1/user_profiles/{id}`.